A developer wiring Claude into a furniture shop's admin panel wants a short product blurb printed to the console. His first attempt logs `message.content` and shows a list of objects, although he expected a plain string.

In the Anthropic TypeScript SDK, a basic request goes through `client.messages.create`, with `max_tokens`, `messages` and `model`. The reply's `content` is a series of blocks, each with a `type`. To print the words, loop over the blocks and read `block.text` from those whose type is `"text"`:

```typescript
const client = new Anthropic();

const message = await client.messages.create({
  max_tokens: 1024,
  messages: [{ role: "user", content: "Write a blurb for an oak bookshelf." }],
  model: "claude-opus-5-6"
});

for (const block of message.content) {
  if (block.type === "text") {
    console.log(block.text);
  }
}
```

The check `block.type === "text"` means that the loop prints only text blocks and skips any others.